**Deciding whether to bring your own key to EFS**

Ask one question: do you want the ability to shut off access to the encrypted records in your bucket? If so, Enterprise Frontier Safeguards (EFS, beta) on Google Cloud lets a platform create a key and later disable it. Two caveats shape the decision. Disabling the key halts your end customers' requests as well, and it does not protect Safety Cases or readable text copies, which use the bucket's own encryption. This option is the customer-managed encryption key, or CMEK, and setup can proceed without it.